**If a credential shows up when I list a Claude Tag Bundle, my cleanup script can edit or remove it, right?**

Only if it isn't read-only. Some credentials in a Claude Tag Bundle are read-only, for example those of a type that the Claude Tag API can't add, and the API can neither update nor delete them. Check the `read_only` field, which is `true` for these. Java and PHP call it `readOnly`, while C# and Go call it `ReadOnly`. This Python example finds them:

```python
import anthropic

client = anthropic.Anthropic()

for credential in client.beta.organization.claude_tag.bundles.credentials.list(
    "capp_011CZkZjLP1cWxj5EtMmdgbq"
):
    if credential.read_only:
        print(credential.id)
```

The Claude Tag API is in beta and available to Claude Enterprise organizations only.